**Glossary: environment terms in Claude Managed Agents**

**Environment.** A reusable configuration template from which containers are spun up in Anthropic's infrastructure. It is defined once and can be referenced by many sessions.

**`environment_id`.** The identifier of an environment. It is a required input when a session is created, so an environment has to exist before the first session does.

**Cloud container operations.** The work of running containers started from an environment on Anthropic's infrastructure. Scaling, the container lifecycle and work orchestration are all Anthropic's responsibility; the developer supplies the configuration.

**`networking` block.** The part of a cloud environment's configuration that sets its network policy. Its `type` is either `unrestricted` or `limited`.

**`unrestricted`.** The open policy. Outbound traffic is allowed everywhere except destinations on a general safety blocklist. It leaves the `web_search` and `web_fetch` tools unlimited as well.

**`limited`.** The deny-by-default policy, in which access is granted through `allowed_hosts`, `allow_package_managers` and `allow_mcp_servers`.

**Self-hosted environment.** An environment with `config: {type: "self_hosted"}`, where tool execution such as `bash` and file operations happens in a container the developer controls. The `networking` block does not apply to it. In one respect it matches `unrestricted` networking: it does not limit `web_search` or `web_fetch`.

**`web_search` and `web_fetch`.** The agent's two web tools, which run on Anthropic's servers. The recommended state for both is off unless the job needs the web.

**`enabled: false`.** The setting that turns a tool off. It belongs on that tool's `configs` entry in the agent toolset, not in the environment, and it is how the web tools are disabled for an agent that runs in an `unrestricted` or self-hosted environment just as in a `limited` one.